**`io.modelcontextprotocol/subscriptionId`**

`io.modelcontextprotocol/subscriptionId` is a `_meta` key defined by SEP-2575, a Model Context Protocol (MCP) proposal created 2025-06-18. It holds the request ID of the `subscriptions/listen` request that opened a subscription. Every notification delivered as part of an active subscription MUST include it, which lets STDIO clients sort notifications from different subscriptions arriving on their one shared channel. SEP-2575 is Final and kept as a historical record, so the current MCP specification takes precedence.

```json
{
  "jsonrpc": "2.0",
  "method": "notifications/tools/list_changed",
  "params": {
    "_meta": {
      "io.modelcontextprotocol/subscriptionId": "<original listen request id>"
    }
  }
}
```